Whether cross-session messaging is enabled in a Claude Code session controls access to one command under both of its names: with messaging not enabled, neither `/peers` nor `/list-agents` is available. A different condition, having a claude.ai account, governs another command. Without such an account, a Claude Code user cannot run `/voice`.